The `glob`, `type`, and `multiline` parameters shape a search with Claude Code's Grep tool. `glob` scopes results by file, using a pattern such as `**/*.tsx`. `type` scopes them by language, with values such as `py` or `rust`. Patterns match within a single line by default, and Claude can set `multiline: true` to match across line boundaries.